**Since the thinking text is hidden by default, does it still eat into `max_tokens` on Claude's Messages API?**

Yes, it does. Thinking, the reasoning Claude performs before answering, counts toward `max_tokens`, and the answer draws on that same limit. Choose a number with room for the two together. Anthropic's Python example pairs `claude-opus-5-6` with 16000:

```python
client = anthropic.Anthropic()

response = client.messages.create(
    model="claude-opus-5-6",
    max_tokens=16000,
    thinking={"type": "adaptive"},
    messages=[{"role": "user", "content": "Which discount should apply first? ..."}],
)
```

A limit sized for the visible reply alone ignores the share that the reasoning uses.